Claude Platform on AWS serves the Cancel a Message Batch endpoint at `https://aws-external-anthropic.$AWS_REGION.api.aws`, and the curl request is signed with SigV4 through the `--aws-sigv4` option:

```bash
curl https://aws-external-anthropic.$AWS_REGION.api.aws/v1/messages/batches/$MESSAGE_BATCH_ID/cancel \
    -X POST \
    -H 'anthropic-version: 2026-10-21' \
    --aws-sigv4 "aws:amz:$AWS_REGION:aws-external-anthropic" \
    --user "$AWS_ACCESS_KEY_ID:$AWS_SECRET_ACCESS_KEY" \
    -H "x-amz-security-token: $AWS_SESSION_TOKEN" \
    -H "anthropic-workspace-id: $ANTHROPIC_AWS_WORKSPACE_ID"
```

`--user` supplies the access key ID and secret access key, `x-amz-security-token` carries the session token, and `anthropic-workspace-id` carries the workspace ID. The region appears in both the hostname and the signing string.